**Q: Am I right that the S&P Global funding-digest slide caps its deals table at six rows? And what happens to a deal whose link is bad?**

Six is the cap. With more than 6 notable deals, the funding-digest skill in the anthropics/financial-services repository shows the top 6 in the table, prioritized by deal size, and adds the footnote "+N additional deals not shown." Each row normally links to the deal's Capital IQ profile through a URL built from the `transaction_id` that the funding tool returns. If a `transaction_id` doesn't produce a valid Capital IQ URL, the skill omits the link cell for that row rather than including a broken link.